**Surely `helm install` just errors out if my script leaves the digest blank for the Claude Enterprise MCP tunnel chart?**

Don't count on it. With an empty digest, Helm installs whichever chart the registry serves, which may not be the one you verified. A script that supplies the digest has to stop on an empty value itself.

This command installs the chart and then checks the rollout:

```bash
helm install mcp-tunnel \
  oci://us-docker.pkg.dev/anthropic-public-registry/charts/tunnel:<chart-version>@<chart-digest> \
  -n mcp-tunnel \
  -f values.yaml &&
  kubectl -n mcp-tunnel rollout status deployment/mcp-tunnel
```

Replace both placeholders with the chart version and digest that you verified. The release name, which follows `helm install`, must keep `mcp-tunnel` in it.